The response request of Anthropic's Safety Cases API (beta) has three fields with three different requirement levels. `determination` is always required and takes `violation` or `no_violation`, judging the Safety Case as a whole. `policy_categories` becomes required when that value is `violation`. `verdicts` is optional in either case. Sending the request closes the Safety Case permanently.